# Worked Example: Summarizing Performance Claims About Claude in Finance

An analyst is asked to summarize four performance statements from Anthropic's Claude for financial services page. For each one, the analyst records who is speaking, what was assessed, and whether the statement reports a result or describes work under way.

**Statement 1: spreadsheets.** "Claude Fable 5 beats Opus 4.8 on our everyday spreadsheet suite at every effort level — and it does it with fewer turns, finishing runs 25–30% faster." The speaker is a customer, the test is that customer's own suite, and the comparison model is named. The analyst ties the 25–30% figure to how fast runs finished.

**Statement 2: trading analysis.** A customer said Claude Fable 5 aced its trading-analysis evaluations nearly across the board and that it had not seen this kind of performance before. The analyst lists factual lookup, conceptual reasoning, root-cause analysis and expected-value analysis, and keeps the word "nearly," which qualifies the claim.

**Statement 3: general finance.** A customer called Claude Fable 5 the strongest finance-first model it had tested, on general finance and on reasoning, and "a notable step up." The ranking covers only models that this customer tested, and the summary says so.

**Statement 4: investigations.** FIS said that it chose Anthropic as its AI agent provider and that together they are building an agent that compresses AML (anti-money laundering) investigations from days to minutes. The analyst preserves "are building" and records credit decisioning, fraud prevention and deposit retention agents as following later. FIS, which places itself at the center of how money moves for thousands of financial institutions worldwide, said its clients won't need to build this infrastructure themselves.